**Q: Can I save a Claude limit reset indefinitely? Where do I see a deadline?**

Don't count on keeping it forever. An unused limit reset expires on the day and time listed on the offer. If yours has an expiry, Claude shows the expiry date in Settings > Usage, which you can open on the web, in Claude Desktop or in Claude Mobile. A limit reset is an offer given occasionally to eligible plans that restores your usage according to its type. Since you're free to use it before reaching any limit, you can spend it ahead of the listed expiry even if you haven't run out of usage by then.